A no-code automation product needs a dropdown where users pick a Claude model. Its backend calls Claude through a Google Cloud project, and the developer needs the exact values to list.

Claude Models on Google Cloud (Anthropic managed) offers these model IDs:

| Family | Model IDs |
| --- | --- |
| Claude Fable | `claude-fable-5-2`, `claude-fable-5-1`, `claude-fable-5` |
| Claude Opus | `claude-opus-5-6`, `claude-opus-5-5`, `claude-opus-5`, `claude-opus-4-8`, `claude-opus-4-7`, `claude-opus-4-6`, `claude-opus-4-5-20251101` (deprecated) |
| Claude Sonnet | `claude-sonnet-5-6`, `claude-sonnet-5-5`, `claude-sonnet-5`, `claude-sonnet-4-6` |
| Claude Haiku | `claude-haiku-5-5`, `claude-haiku-4-5-20251001` |
| Claude Mythos (limited availability) | `claude-mythos-5-2`, `claude-mythos-5-1`, `claude-mythos-5` |

Two IDs carry a date suffix: Claude Opus 4.5 and Claude Haiku 4.5. The dropdown can flag Claude Opus 4.5 as deprecated. Because the three Claude Mythos models have limited availability, the developer should list them only if the Anthropic organization has access, since a model it can't access returns a 404 `not_found_error`.